**Q: Is it safe to assume each newer Claude model caches shorter prompts than the one before?**

No, the minimum cacheable prefix for prompt caching doesn't move in one direction across generations. Opus 4.1 needs 1024 tokens while Opus 4.5 and Opus 4.6 need 4096, and the newest models need 512. Take a prompt of 3K tokens with a `cache_control` marker: Claude Opus 5, Opus 4.8 and Sonnet 4.6 cache it, whereas Opus 4.6 and Haiku 4.5 skip it with no error.

One upgrade does help directly. Claude Opus 5 cuts the Opus 4.8 minimum in half, from 1024 tokens to 512. Prompts in that range, too short to cache on Opus 4.8, begin creating cache entries on Opus 5 without changes to your caching code.